**Selecting the model in the URL with `:rawPredict`**

On most platforms a sample Messages API request (beta Create a Message) names its model in the JSON body, but one of them leaves `model` out of the body and puts the ID at the end of the URL, as `models/claude-opus-5-5:rawPredict`. That platform is Google Cloud (Google managed), where the curl command starts with:

```bash
curl https://aiplatform.googleapis.com/v1/projects/$ANTHROPIC_VERTEX_PROJECT_ID/locations/global/publishers/anthropic/models/claude-opus-5-5:rawPredict \
```